Amara, a freelance developer, has Claude Code Action analyzing new issues in a client's GitHub repository. The analysis is in place, but she still needs a way for its conclusions to end up as tags on the ticket, and she is unsure how to say which ticket to change.

The issue triage example in the action's solutions guide handles labeling with a dedicated script. After the analysis, the prompt tells Claude to run:

```
./scripts/edit-issue-labels.sh --add-label "label1" --add-label "label2"
```

Each label gets its own `--add-label` flag, and `label1` and `label2` stand in for real label names. The command takes no issue number in this example, because the number is read automatically from the workflow event, here a newly opened issue. Amara places `scripts/edit-issue-labels.sh` in the client's repository, as the example requires, and puts the command in her prompt.